Checking balances and verifying collections are two jobs that can be requested in natural language when an AI assistant has a direct connection to a user's instance of the Monk Finance Platform. The component that supplies this connection is the Monk MCP server. These capabilities are claimed in the server's Claude marketplace listing, which closes its two examples with the words "and more."